**Once Anthropic agrees to serve git for a self-hosted session, can git still be blocked? I'm seeing "access denied" in the runner log.**

Yes. Being served by the Anthropic git proxy doesn't guarantee access. On a Claude Code self-hosted runner started with `--use-anthropic-git-proxy`, a served session can still be refused. Two examples are an organization policy that denies git access for that session, and a session that has no authorization for the repository. In that case the runner's log has a line containing `remote: access denied by the git proxy`. Read that line to the end, because the text after that phrase gives the reason for the refusal. Self-hosted environments are a public beta feature on Team and Enterprise plans.